A museum's two-person IT team is reorganizing where its agent secrets live, and Hana wants to move one stored secret into a different vault. She needs to know what the declaration cannot go without and whether the move is a quiet edit.

The `anthropic_beta_vault_credential` resource of the Anthropic Terraform provider has two required arguments. The first, `auth`, is the authentication configuration for the credential. The second, `vault_id`, is a string that identifies the vault to create the credential in. `display_name`, `metadata` and `betas` are optional.

Hana's move is not an in-place update. `vault_id` cannot be updated in place, so changing it replaces the resource: Terraform destroys the existing credential and creates it again in the vault she names. She should expect a destroy and a re-create when she points `vault_id` at the other vault.